# What Sets Off a Skill, an Agent and a Hook

Skills, agents and hooks each come into play differently under the component schemas of the create-cowork-plugin skill, in Anthropic's anthropics/knowledge-work-plugins repository.

**Skills load in stages.** Roughly 100 words of metadata, the skill's name and description, are always in context. The SKILL.md body, with its core knowledge of under 5k words, follows when the skill triggers. Bundled references, examples and scripts are unlimited in size and come in as needed.

**Agents show their triggering conditions through examples.** In the sample `code-reviewer` agent, the description carries `<example>` blocks. One reads:

```markdown
<example>
Context: User has just written a new module
user: "Can you do a deep review of this code?"
assistant: "I'll use the code-reviewer agent to provide a thorough analysis."
<commentary>
User explicitly requested a detailed review, which matches this agent's specialty.
</commentary>
</example>
```

Each block pairs a situation and a user message with the assistant's reply, then explains the match in `<commentary>`. What the agent does once it runs is set out in the Markdown body: its role, core responsibilities, analysis process and output format.

**Hooks fire on events.** A hook is tied to a named event such as `PreToolUse`, which occurs before a tool call executes. For deterministic checks, a command-based hook runs a shell command:

```json
{
  "type": "command",
  "command": "bash ${CLAUDE_PLUGIN_ROOT}/hooks/scripts/validate.sh",
  "timeout": 60
}
```

For complex logic the schemas instead recommend a hook with `"type": "prompt"`, supported on Stop, SubagentStop, UserPromptSubmit and PreToolUse.